The agent state pattern in the plugin-settings skill (plugin-dev plugin, anthropics/claude-plugins-official) includes a hook that coordinates agents. `FRONTMATTER` holds the YAML between the `---` markers of `.claude/multi-agent-swarm.local.md`. The hook pulls `agent_name` and `coordinator_session` out of it with `grep` and `sed`, then uses `tmux send-keys` to send a completion message to the coordinator session.

```bash
AGENT_NAME=$(echo "$FRONTMATTER" | grep '^agent_name:' | sed 's/agent_name: *//')
COORDINATOR=$(echo "$FRONTMATTER" | grep '^coordinator_session:' | sed 's/coordinator_session: *//')

# Send notification to coordinator
tmux send-keys -t "$COORDINATOR" "Agent $AGENT_NAME completed task" Enter
```